Yusuke Kaji of Rakuten, where he is General Manager of AI for Business, drew an analogy between corporations and AI agents in his Q&A with Anthropic on Claude Managed Agents. "The modern corporation was invented to reduce the cost of coordination," he argued, and he added that Rakuten believes AI agents will do the same for innovation, meaning that they will reduce its cost.